**Which characters should I allow in the key details that an EFS customer sends me?**

Only letters, digits, `:`, `/`, `.`, `-` and `_`. Reject anything else when you add a customer's key for Enterprise Frontier Safeguards (EFS) on Claude Platform through the Admin API.

The risk comes from the `ant` CLI, which treats a value such as `@.env` as a file name and sends that file's contents. A crafted "key name" could therefore send a local file's contents from the machine that runs the command. A check in Python:

```python
import re

def check_key_value(value: str) -> str:
    if not re.fullmatch(r"[A-Za-z0-9:/._-]+", value):
        raise ValueError("unexpected character in key value")
    return value
```

Run it on every returned value, such as an ARN, resource name or vault URI.